Pinning a Claude Tag Federated agent access rule to a single token subject does not always limit access to a single channel. The rule can also admit identity tokens from other sessions, such as those in further public channels shared across the same Enterprise Grid. This occurs after a public Slack channel is shared inside the Grid, since those sessions can then use that channel's agent ID, the `cagt_` part of the `sub` claim.